**Briefing: the Followrabbit plugin**

Followrabbit is a plugin listed in the Claude plugin marketplace, at claude.com/marketplace/plugins/followrabbit. Its subject is cloud cost optimization for GCP infrastructure, where GCP stands for Google Cloud Platform. Cost optimization in this sense means reducing what a team spends to run its cloud resources.

According to the marketplace listing, the plugin has two functions. The first is review: Followrabbit looks at changes and assesses their cost impact. The second is action: it auto-applies savings recommendations, so that a suggested way of spending less is put into effect automatically and is not only reported.

The tool named for this work is the followrabbit CLI. A CLI, or command-line interface, is a program operated through typed commands. The plugin and the CLI share a name but are distinct things in the listing's description: Followrabbit is the marketplace plugin, and the followrabbit CLI is what it uses to review changes and apply savings.

The listing's one-line summary reads: "GCP cost optimization: review changes for impact and auto-apply savings using followrabbit CLI." Its longer description opens with "Cloud cost optimization for GCP infrastructure." GCP is the only cloud platform that either description names.